**Tracking down structured output problems on Opus 5.6 and Sonnet 5.6**

Structured output problems on Opus 5.6 and Sonnet 5.6 can be caused by a schema or by retries that are missing. A developer looking for these causes can have Claude Code search for them. Detection of both was added on January 5, 2027 with Claude Code 2.1.359, and the command that performs it is `/claude-api prompt-audit`.